The code execution tool of the Anthropic API is enabled by passing its predefined schema in the request's tools list. The Claude Academy course Building with the Claude API does this in Python, where `chat` is the course's own function for sending messages to Claude:

```python
chat(
    messages,
    tools=[{"type": "code_execution_20250825", "name": "code_execution"}]
)
```

The schema has two fields: `type`, set to `code_execution_20250825`, and `name`, set to `code_execution`.